Seven regulatory agencies had requirements bearing on the removal of the lead cables in Lake Tahoe, and showing that removal was feasible meant bringing those requirements together in comprehensive permit applications. By Anthropic's account, Claude helped with that synthesis and also produced environmental reports used in permitting across all seven agencies. The community group directing this regulatory work was the Tahoe Lead Removal Project.